An opaque string such as `EqQBCgIYAhIM1gbcDa9GJwZA2b3h...` near the end of a streamed thinking block is not part of the thinking text. The Claude Messages API uses it to verify the integrity of the block. It arrives right before `content_block_stop`, in a delta of type `signature_delta`. The text of the block's `thinking` field comes earlier, in deltas of type `thinking_delta`.